**Extend: document processing from a Claude chat**

Extend is a plugin in the Claude marketplace, where it carries the tagline "Turn documents into structured data". Structured data here means information separated into named pieces, such as fields, tables and line items. The plugin's listing names four operations that a user can carry out from chat: parsing, extracting, classifying and splitting documents.

Extraction has the most detailed description. According to the listing, Extend pulls fields, tables and line items out of four kinds of input: PDFs, images, Office files and spreadsheets.

Classification and splitting deal with whole documents. The listing says that the plugin can identify document types, which answers the question of what a given file is. It also says that the plugin can break bundles into separate documents, which applies when several documents arrive together as one. A further capability puts data into a document instead of taking it out: by the listing's account, Extend can fill PDF forms.

The listing also describes work that goes beyond a single request. Users can build reusable extractors, classifiers and workflows and test them on real documents. They can then run them at scale in their Extend workspace. The description therefore covers two kinds of use: handling documents directly from chat, and building components that are tested first and run at scale afterward.